**`input_examples` belongs to bash, not to code execution**

Someone copying optional settings from a bash tool entry to a code execution entry in the beta Claude Messages API can carry over four fields but should leave one behind. `strict` and `defer_loading` (both booleans), `cache_control` and `allowed_callers` are accepted on both kinds of tool. The exception is `input_examples`: it is listed for `bash_20241022` and `bash_20250124`, but for no version of the tool named `code_execution`, from `code_execution_20250522` through `code_execution_20260521`.

```json
{
  "type": "code_execution_20250522",
  "name": "code_execution",
  "cache_control": null,
  "strict": false
}
```